**What breaks if we just block the plugin update hosts for Claude Desktop on 3P? Will people be locked out of Code sessions?**

Nobody is locked out. With a plugin update host blocked by your firewall, Code sessions in Claude Desktop on third-party (3P) still start. The effect is on plugin versions: any plugin that Claude Code can't fetch remains at the version that's already installed.

To get automatic updates working in local Code sessions, allow the host of each marketplace that has auto-update on, plus the hosts that its plugins come from, such as `github.com`. Addresses that start with `git@`, and plugins listed only by a GitHub `owner/repo` name, need SSH on port 22.